After connecting an Amazon S3 bucket for a sales-email drafting tool, an operations developer wants to see when Anthropic uses the access it was given. She is about to build a spreadsheet that infers this from the timestamps of new objects.

Her AWS account already keeps a relevant record. Customer-owned storage in Enterprise Frontier Safeguards (EFS), which is in beta, keeps workspace data in the customer's own bucket. On Amazon S3, Anthropic gets access through roles that the customer creates. The customer's account logs record each time Anthropic assumes one of those roles, and AWS CloudTrail is where Anthropic's calls appear.

Instead of maintaining the spreadsheet, she can check CloudTrail in her own account for the occasions when Anthropic assumed one of the roles. This applies to customer-owned storage on Amazon S3.